**MCP server rejects a tool call. Abort the query?**

No. The Rust client in the Model Context Protocol (MCP) "Build an MCP client" tutorial (docs version 2026-07-28) treats a rejected call as the model's mistake to correct. When `session.call_tool(params).await` returns an `Err(error)`, the client reports the failure to Claude as a `tool_result` block flagged with `is_error`, then continues with the next tool request:

```rust
tool_results.push(json!({
    "type": "tool_result",
    "tool_use_id": id,
    "content": format!("Tool call {name} failed: {error}"),
    "is_error": true,
}));
continue;
```

Here `name` and `id` come from Claude's `tool_use` block, the request to run the tool. Returning the error text lets Claude read the message and try something else. It also keeps the rule that every `tool_use` has a matching result.